Asking `claude-opus-5-6` to plan a no-downtime move of a 2 TB orders table, and reading a summary of its reasoning from the stream, takes one Python SDK call to the Claude Messages API. The request sets `max_tokens` to 20000 and combines adaptive thinking with the summarized display. Claude Opus 5.6 sends the summary after the reasoning ends, so a pause comes first. Everything is passed to `client.messages.stream()`:

```python
client = anthropic.Anthropic()

with client.messages.stream(
    model="claude-opus-5-6",
    max_tokens=20000,
    thinking={"type": "adaptive", "display": "summarized"},
    messages=[{"role": "user", "content": "Plan a no-downtime move of a 2 TB orders table."}],
) as stream:
    for event in stream:
        if event.type == "content_block_delta" and event.delta.type == "thinking_delta":
            print(event.delta.thinking, end="", flush=True)
```